The demand forecasting and inventory optimization pilot in Anthropic's Enterprise AI Transformation Guide for Retail uses systems that analyze sales patterns, seasonality, trends and external factors to generate inventory recommendations. Those recommendations cover demand forecasting by SKU (stock-keeping unit, an individual product item), store and region; replenishment timing and quantities; markdown optimization; new product forecasting; and seasonal planning. Human buyers and planners review the recommendations before any action is taken.